**Q: Since Anthropic's FRONTEND_AESTHETICS_GUIDE.md is so keen on creative backgrounds, I assume piling on several effects at once is what it wants?**

That assumption is mistaken. The `<use_creative_backgrounds>` block closes with this position: "One sophisticated background creates more impact than multiple competing elements." The guide wants a single well-designed background, and it also sets an implementation priority, telling Claude to prefer CSS-only implementations that use transform/opacity, with performance given as the reason. The file is in the `prompts` folder of `anthropics/riv2025-long-horizon-coding-agent-demo`, the repository Anthropic built for the AWS re:Invent 2025 demo, which is now archived and no longer maintained.